**Q: If a text-only spec skips a tolerance, I'd expect Claude to fill in our shop's usual one so the rfq-to-quote estimate can move along. Does it?**

It does not. On Path A of the rfq-to-quote skill in Claude for Manufacturing, which builds from written specifications with no drawing, a missing tolerance is left null and listed on `unreadables`, the estimate's list of gaps. The plant's usual tolerance is not applied: with no drawing, there is no general note to apply.

Missing dimensions are not invented either. A dimension that the text does not give goes on `unreadables` and becomes a question to the customer. Any feature that cannot be built without that dimension is not built.